**Browser shows "Remote Control disconnected." What do I do at the computer?**

Look at what Claude Code is doing there, because the fix follows from its local state. The same goes for a **Can't reach** message.

- If an interactive session displays `Remote Control disconnected`, read the reason given on that line and follow the reconnect steps for that reason.
- If Claude Code isn't running at all, start it again and bring the session back. Remote Control depends on the local `claude` process, so the session stays offline until you do.
- If an interactive session is running with no failure shown, leave it alone. It reconnects by itself once the machine is awake and online.